`computer_20251124` and `computer_20250124` are earlier versions of Claude's computer use tool, and they have their own token overhead. They add 466–499 tokens to the system prompt, and each tool definition takes about 735 input tokens, a figure measured with `computer_20250124`. Neither number applies to `computer_toolset_20260801`, which adds about 4,500 input tokens when declared with its default members.